**Worked example: one popup from URL to handoff with Popups Design & Copy - Automations.app**

Suppose the owner of a small online tea shop wants a popup, meaning a message shown over a web page, and uses Popups Design & Copy - Automations.app, a plugin listed in the Claude marketplace. The stages below follow the capabilities that the plugin's listing describes; the shop is hypothetical.

**Supplying the inputs.** The owner provides the shop's website URL and its brand kit. These are the two materials from which, according to the listing, the plugin produces a design, the copy and mobile-ready HTML previews.

**Getting the words.** Copy is the text inside the popup. The owner can ask for a headline, an offer, a call to action (the prompt that asks the visitor to act), a signup form and a success message to show after the form is submitted. All five are listed as things that the plugin writes.

**Planning beyond the look.** The listing also says the plugin plans targeting, accessibility checks and A/B tests. For the tea shop, targeting concerns which visitors see the popup, and an A/B test compares two versions, such as two candidate headlines, to learn which performs better.

**Handing off the result.** Two routes remain. The owner can take the result to whichever popup builder the shop already uses, or can have it prepared for Poptin. The listing presents the Poptin route as optional.